Claude's access to a German corporation's records through this connector is tied to the person using it: Claude holds that user's rights and reaches only the companies the user can access. The records are the GmbH or UG data stored in Legistry, a service whose Claude marketplace listing says it takes on formation, bookkeeping and taxes for Kapitalgesellschaften (corporations) in Germany.